**Is Claude Code or a mod asking for settings?**

A mod may want to answer Claude Code's own settings read differently from a request made by a mod through `$.settings.read`. Inside the `settings.read` hook, the property that reveals the caller is `next.origin`. A calling mod appears by name in its `plugin` field, while Claude Code appears as `{ plugin: 'engine', tier: 'core' }`. Claude Code's reads reach the hook starting with v2.1.304.

```javascript
on('settings.read', async ($, e, next) => {
  const fromClaudeCode = next.origin.plugin === 'engine' && next.origin.tier === 'core'
  $.ui.log(fromClaudeCode ? 'Claude Code is reading' : 'A mod is reading')
  return next(e)
})
```